A freelance fitness coach opens his laptop on Monday with no clear idea of where to begin. His GoHighLevel list mixes things he missed last week with things due today and later on.

The plan-my-day skill in the Task Manager for GoHighLevel plugin, available through the Claude marketplace, makes a plan for the day or the week from GoHighLevel tasks. It draws on overdue tasks, today's tasks and later ones, puts them in a sensible order, and names the customer behind each one. According to its description, the skill is meant for questions such as what to do today or what is on my list. Asking either question is how the coach gets his plan, with each client attached.